**Q: I assumed the audio controller methods in the Zoom Windows Meeting SDK return a plain bool for success or failure. Is that right?**

No. The four `IMeetingAudioController` methods shown in the Zoom plugin's architecture guide each return an `SDKError`, and all four are declared pure virtual. `SetEvent` takes a pointer to the event listener, `JoinVoip` takes no arguments, and `UnMuteAudio` takes a user ID. `MuteAudio` takes a user ID plus `allowUnmuteBySelf`, a bool that defaults to `true`. The interface has further control methods beyond these four.

```cpp
virtual SDKError SetEvent(IMeetingAudioCtrlEvent* pEvent) = 0;
virtual SDKError JoinVoip() = 0;
virtual SDKError MuteAudio(unsigned int userid, bool allowUnmuteBySelf = true) = 0;
virtual SDKError UnMuteAudio(unsigned int userid) = 0;
```